**Q: Where do assertions go for an Agent Skill eval? Separate file?**

No separate file is needed. Assertions, the verifiable statements graded against a run's output, go in `evals/evals.json` inside your skill directory. Give each test case an `assertions` array of strings next to its `id`, `prompt`, `expected_output` and `files`:

```json
{
  "skill_name": "csv-analyzer",
  "evals": [
    {
      "id": 1,
      "prompt": "I have a CSV of monthly sales data in data/sales_2025.csv. Can you find the top 3 months by revenue and make a bar chart?",
      "expected_output": "A bar chart image showing the top 3 months by revenue, with labeled axes and values.",
      "files": ["evals/files/sales_2025.csv"],
      "assertions": [
        "The output includes a bar chart image file",
        "The chart shows exactly 3 months",
        "Both axes are labeled",
        "The chart title or caption mentions revenue"
      ]
    }
  ]
}
```

Every test case carries its own list, so the checks match that prompt.